People who wanted to review how they work with Claude each month gained a way to do so from their phones, in addition to the web. According to Anthropic's Claude changelog, the feature reached general availability and could be opened in both the iPhone and Android apps, although some accounts might not have had it yet because the rollout was still under way. The feature in question is Claude's monthly recap.